The founder of a small software company has been told to describe how each clip of his demo video opens, but he has no film background and doesn't know what such a description sounds like.

The QuickDesign skill, in the anthropics/claude-plugins-community repository, offers wording in its first-frame reference for prompts to the Seedance video model. It recommends writing a segment's starting framing as a still composition, since it considers camera-motion language unreliable across segments. Its example phrasings include:

- "Medium shot framing chest-up"
- "Over-the-shoulder, with the laptop screen visible in foreground"
- "Wide shot, full body in frame, environment dominant"
- "Vertical 9:16 selfie POV — face fills the upper two-thirds of the frame"

Each one says what the frame contains, and none says how the lens moves. For a clip that shows his product on a screen, the over-the-shoulder phrasing fits directly.